Before switching a support bot from Claude Sonnet 4.6 to Claude Mythos 5.2, its developers will want to know how much larger their particular prompts become in tokens. The increase varies with content, so the reliable method is a paired measurement. Take a real request and submit it twice to the token counting endpoint (`messages/count_tokens`), first with `claude-sonnet-4-6` and then with `claude-mythos-5-2` as the `model`. Comparing the two `input_tokens` numbers shows the change for that workload.